**I'm new to this. If I ask Claude to go through my inbox folder, what happens with emails that have a blocked label?**

They don't show up. Under sensitivity label blocking (beta, Enterprise plans), when Claude lists or searches a mail folder through the Microsoft 365 connector, it leaves out emails with a blocked Microsoft Purview sensitivity label and emails whose label can't be determined. Searching a shared mailbox has the same result. If Claude tries to open an email with a blocked label, or one of that email's attachments, it gets a notice instead of the content. A search of a whole mailbox has a different condition: blocked emails are left out only when Microsoft's search index holds the label.